**Resuming work on an archived Claude project**

Bringing a shelved Claude project back into active use restores its members, permission levels, and knowledge exactly as they were. A user who already has the archived project open clicks the "..." button at the upper right and confirms. Someone browsing the archived projects tab at claude.ai/projects can instead find the project there, click its "..." button in the same corner, and pick "Unarchive."